A game developer keeps two Claude Code sessions open, one named `physics` and one named `renderer`. Whenever the physics work changes a data structure, he copies Claude's explanation from one terminal and pastes it into the other.

Session mentions replace the copying. Claude Code 2.1.232 (August 13, 2026) let users type `@` in the prompt to mention another Claude session by name. Claude then uses `SendMessage`, its tool for messaging other sessions, to reach that session directly. In the physics session he types `@`, mentions `renderer`, and says what to pass along.

That release also removed a confirmation step. `SendMessage` began delivering to a bare name when it exactly matches one live session, instead of first asking to confirm with a ref.